**Four ways to plug in an integration**

Noor, a backend developer, was told by a teammate to "hook Claude Code up to the inventory database." She has the name of a program that does it but doesn't know what kind of thing it is or where to register it.

That program is an MCP server: it gives Claude tools, prompts, or resources over MCP (Model Context Protocol), the open standard for connecting AI tools to external data and services.

Claude Code accepts an MCP server through any of four routes:

* the `claude mcp add` CLI subcommand
* an entry in `.mcp.json`
* a plugin, which is an installable bundle that can include MCP servers
* a claude.ai connector, which is a server added to her claude.ai account

If Noor signs in to Claude Code with that account, her connectors appear in `/mcp` beside the servers she added locally.